To have the Claude API drop old tool results with no tuning at all, a developer adds two arguments to `client.beta.messages.create` in the Python SDK:

```python
betas=["context-management-2025-06-27"],
context_management={"edits": [{"type": "clear_tool_uses_20250919"}]},
```

The first opts in to the context editing beta. The second holds a single edit with only a `type` field, so the remaining options stay at their defaults. The strategy selected this way is tool result clearing, `clear_tool_uses_20250919`.